Policies, metric definitions and product specs are examples of material that an agent consults only occasionally. Anthropic's October 22, 2026 guidance on single agent loops says to avoid code that fetches such content and pastes it into prompts. Two placements are offered in its place: a search or lookup tool invoked by the model, or reference files bundled within a skill. Among the three sources of domain reasoning Anthropic names, alongside skills and MCP tools, this occasional reference role belongs to knowledge bases.